**Can an app that gives Claude tools still stream?**

A developer who already streams text replies, so that users can read while Claude is writing, may later add tools to the app. Streaming remains available in that case, because the Claude Messages API can stream tool calls as well as text. The course Tool use with the Messages API teaches this in its lesson titled "Streaming tool calls: No more frozen spinners."